Two product descriptions need writing, and both requests should go to the Claude API in one submission. Batch processing covers this. Write each request as for a standard Messages API call, place it under `params`, and label it with a `custom_id` identifier. In the Anthropic TypeScript SDK, the resulting array becomes a Message Batch through `client.messages.batches.create({ requests })`:

```typescript
const batch = await client.messages.batches.create({
  requests: [
    {
      custom_id: "desk-lamp",
      params: {
        model: "claude-opus-5-6",
        max_tokens: 1024,
        messages: [{ role: "user", content: "Describe a desk lamp" }]
      }
    },
    {
      custom_id: "office-chair",
      params: {
        model: "claude-opus-5-6",
        max_tokens: 1024,
        messages: [{ role: "user", content: "Describe an office chair" }]
      }
    }
  ]
});
```